A Primary Owner at a consulting firm inherited a departed colleague's pitch deck when it came over from claude.ai/design. He plans to delete it in Claude and run the organization-wide move again to get a fresh copy.

That plan would lose the deck in Claude. Deleting a moved Claude Design project's artifact stops links to it from working and discards anything that existed only in the artifact, including changes, comments, and sharing set in Claude. Moving several projects at once, including with "Move everything," skips a project that has already moved, even after its artifact is deleted. His case is stricter still: when someone else owns the artifact, such as the Primary Owner after the project's owner has left, deleting it means the project can't be moved again. Only the read-only standalone copy and its download would be left.